Braintrust's Claude-powered recruiting platform offers job seekers career growth opportunities, according to Anthropic's case study of the company. It provides personalized job recommendations and insights into where a candidate stands. With that transparency, job seekers can identify skill gaps and connect with mentors to improve their qualifications.